**`last_results` is out of date until `add_response` runs**

`last_results` is declared like this in the sample Python async tool loop for the Claude Messages API:

```python
last_results: dict[str, ToolResultBlockParam] = {}
```

Keyed by `tool_use` id, it has the results in the last message while no response from Claude follows that message. During a hold, when the loop leaves Claude's `wait` call unanswered, the response isn't stored yet, so the dictionary still has the results from before it. Decide whether to skip a progress update only after `add_response`.